**Glossary for federating Okta workloads to the Claude API**

**Workload Identity Federation (WIF).** The arrangement in which a workload presents a token signed by its identity provider, here Okta, and Anthropic returns a short-lived access token for the Claude API. The workload has to be able to request a token from Okta's `/v1/token` endpoint and to reach `api.anthropic.com`.

**`client_credentials`.** The OAuth 2.0 grant through which an Okta service application obtains its signed JSON Web Token (JWT).

**Custom authorization server.** The kind of Okta server that must issue the token. The built-in `default` server counts as one. Custom authorization servers require API Access Management to be enabled in the Okta organization.

**Org authorization server.** The Okta server whose token endpoint is `/oauth2/v1/token`, recognizable because the path contains no authorization server ID. Okta publishes no signing keys for tokens that it issues directly, so external parties cannot validate them and they are unusable for WIF.

**`iss`.** The claim that holds the issuer URL of the authorization server.

**`sub`.** The claim that Okta fills with the application's Client ID when a service app uses `client_credentials`.

**`aud`.** The audience claim, taken from the audience configured on the custom authorization server. Anthropic validates it against one fixed value, `https://api.anthropic.com`.

**Discovery mode.** The key setting on the federation issuer (Anthropic's record of the Okta server), written `"jwks": {"type": "discovery"}`. Anthropic reads Okta's `.well-known/openid-configuration` document, finds the `jwks_uri` advertised there, and fetches the JWKS (the set of signing keys) from that address.